**"Authorization with the MCP server failed"**

"Authorization with the MCP server failed" is a connector error that Claude shows on claude.ai or in the desktop app, usually after the OAuth flow has started. Its most common causes are these:

- an issuer mismatch
- an audience mismatch
- missing PKCE support
- token refresh failures
- a slow token endpoint
- a server URL that redirects to a different host

The developer of the MCP (Model Context Protocol) server can use this list as the set of things to check.